While chatting with Claude about a rough month, Sam, a freelance illustrator, sees an offer to make a personal plan for getting through hard moments. Money is tight, and he doesn't recognize the name attached to it. He wants to know who is behind the tool and whether a subscription will follow.

The safety plan tool among Claude's crisis resources is provided by Koko, a nonprofit that builds free, anonymous mental health tools. Koko is not part of Anthropic. Sam needs no account to make a plan, and the service costs nothing, though data usage from his carrier may apply.

Koko can't answer questions about Claude, accounts, or billing; those go to support.claude.com. A safety plan also doesn't replace crisis support, so in a crisis Sam should contact a helpline at claude.findahelpline.com.